A developer is extending a payroll workflow for a landscaping company's books and wonders whether the warnings about accounting data concern only financial reports, or her payroll step too.

They cover it. Anthropic's knowledge-work-plugins GitHub repository contains the Small Business plugin, and in it the file `small-business/shared/quickbooks-report-traps.md`. The file documents seven ways a QuickBooks tool "will hand you a confident, wrong number." It says that every skill calling any QuickBooks tool, whether for reports, aging or payroll, must apply every rule it lists.

The scope is therefore set by the connector, so any call to QuickBooks brings all the rules into force. The traps include a constrained aging call that reports its subset as the whole book, and a profit-and-loss summary that shows expenses as zero.